Over-fixing, in the Claude Managed Agents "iterate" fixture, means changing a function that would have started working without any edit of its own. The fixture sits at `managed_agents/example_data/iterate` in Anthropic's claude-cookbooks repository and plants three bugs in `calc.py`. After two of them are repaired, the remaining failure clears by itself, since `mean()` relies on internal calls to `add` and `divide`. A direct edit to `mean()` is therefore what the fixture's README labels over-fixing. The test in question is `test_mean`, which the README singles out as the interesting bug.